The LLM judge in the Claude Cookbook's retrieval augmented generation (RAG) guide, published July 2, 2024, graded substance rather than wording in its recorded end-to-end evaluation. Claude 3.5 Sonnet served as the judge, comparing each Generated Answer from Claude 3 Haiku with a reference called the Correct Answer. It passed answers that were more concise, phrased differently or more detailed than the reference. Two conditions applied: the answer could not contradict the Correct Answer, and it could not miss critical information.